**I've taught for twenty years, but getting students to build lasting context with an AI is new to me. What concrete classroom strategies exist?**

Three strategies appear in Claude Academy's Teaching AI Fluency course for teaching cognitive environment building, which means developing the shared context that lets humans and AI work together effectively. First, design assignments that require multiple interactions with AI over time, so that one prompt cannot finish the job. Second, share your own AI collaboration process with the class. Third, encourage students to document how their interactions evolve. All three come from the lesson on the Description-Discernment loop, the course's term for the moment-to-moment craft of sustained conversation with AI.